"Nothing new was linked." and "[Bank] is already linked." are messages in Claude's Personal Finance (beta, US only, Pro, Max and Ultra plans), and both mean that Claude found no new account. To add an account, link the bank again. When Plaid, the network that connects Claude to banks, lets you choose accounts, share the new one along with every other account that you want Claude to read.